**Permission mode: Manual for Gmail changes**

**Permission mode** is a setting in Claude's message box, present in some message boxes and not others. With the Gmail connector, selecting **Manual** is one of the steps for approving each email change yourself; the option can also read **Manually approve**. In Claude for iOS and Android, select **+** to find the setting. New conversations can start in **Auto**, where Claude can change email without asking, so check the mode before requesting a change.